Wonda is the AI coach that Wondr Health, a digital health company with a behavior-based weight management program, built with the AI-native engineering firm Blank Metal. It is powered by Claude through Amazon Bedrock. Wondr sped up the build by arriving with four kinds of material already prepared: user personas, program content, escalation guidelines, and a personality document. Anthropic's case study of the project says this preparation compressed weeks of discovery into days and carried into the evaluation of Wonda.